After deploying new plugin settings for Claude Code, helpdesk lead Sam wants evidence that they landed, both on a colleague's workstation and in the build pipeline.

On a single machine the check is interactive. Sam starts Claude Code and runs `/plugin`. A successful rollout shows the marketplace, which is the catalog the plugins come from, along with the plugins themselves.

For CI, Sam uses a non-interactive run with streamed JSON output:

```bash
claude -p "hello" --output-format stream-json --verbose
```

The output includes an `init` event, and its `plugins` field lists the plugins that loaded. Because `-p` and CI runs install plugins in the background, a plugin can be missing from the first turn. Setting `CLAUDE_CODE_SYNC_PLUGIN_INSTALL=1` makes the run wait for the install before its first query.